One container image may run on platforms that deliver the identity provider's JWT differently. The Claude SDK can then take the JWT from the environment while a Workload Identity Federation profile supplies the other settings. Either variable works:

```bash
export ANTHROPIC_IDENTITY_TOKEN_FILE=/var/run/secrets/anthropic.com/token
# or the literal JWT:
export ANTHROPIC_IDENTITY_TOKEN=eyJhbGciOiJSUzI1NiIs...
```

The SDK uses this fallback when the profile leaves out `authentication.identity_token`.